# Code review: a Claude Code `managed-settings.json` draft

The author wants developers to run only vetted extensions in Claude Code and submitted this policy, with a note that a `blockedMarketplaces` list will follow:

```json
{
  "strictPluginOnlyCustomization": ["skills", "hooks"]
}
```

**Comment 1: two types are uncovered.** The key blocks customizations from user and project sources and stops skills-directory plugins loading. This array covers skills and hooks only. Add `agents` and `mcp`, or set `true` for all four.

**Comment 2: installs and flags stay open.** `strictPluginOnlyCustomization` doesn't control which plugins users install, and the CLI flags that sideload plugins, agents, and MCP servers still work. Pair it with the `strictKnownMarketplaces` allowlist and `disableSideloadFlags`.

**Comment 3: MCP needs its own key.** `disableSideloadFlags` rejects `--mcp-config` unless each server in it is an in-process `type: "sdk"` entry. A server named in `allowedMcpConfigFlagServers` is still accepted, and a session with such a server runs without `--plugin-dir` plugins. The setting leaves `.mcp.json`, `claude mcp add`, and servers a local Agent SDK application adds with `setMcpServers()` unrestricted, so add `allowedMcpServers` beside it.

**Comment 4: consider command sources.** Plugins with a `command` source install by running a command on the user's machine. `disableCommandPluginSources` prevents them from installing or updating and stops them loading in terminal sessions. It blocks `headersHelper` commands too, but no other source type.

**Comment 5: know the blocklist's reach.** `blockedMarketplaces` is evaluated before the allowlist. It matches marketplace sources, so a marketplace already registered from a source it doesn't match stays unblocked.